**Q: A gap analysis from the privacy-legal plugin came back citing from training knowledge. What should a reviewer verify first?**

Start with dates and pinpoint citations. According to the reg-gap-analysis skill in the privacy-legal plugin of Anthropic's claude-for-legal repository, the highest-fabrication items in privacy gap analyses cited from training knowledge are these three:

- New state-law effective dates.
- Enforcement-begins dates.
- Article/section pinpoints, meaning references to a specific article or section.

The skill says to spot-check those first. This advice appears in its example wording for the reviewer note's **Sources:** line, used when no legal research connector is configured or none returns results. That example opens with `not connected — cites from training knowledge`.